**Code review: a Cloud Run service whose WIF token provider never refreshes (Anthropic Python SDK)**

This service reaches the Claude API with Workload Identity Federation (WIF), in which the SDK exchanges a Google identity token for a Claude API access token. The submitted provider was:

```python
request = google.auth.transport.requests.Request()
TOKEN = google.oauth2.id_token.fetch_id_token(request, "https://api.anthropic.com")


def fetch_google_identity_token() -> str:
    return TOKEN
```

**Finding.** The token is fetched once at import. A provider is supposed to return a fresh identity token from the metadata server, because Google identity tokens expire after roughly 1 hour and the SDK calls the provider again before expiry to repeat the exchange. Here it would keep receiving the startup token.

**Requested change.** Move the fetch inside the function and keep the client construction as follows:

```python
import os
import anthropic
import google.auth.transport.requests
import google.oauth2.id_token
from anthropic import WorkloadIdentityCredentials


def fetch_google_identity_token() -> str:
    request = google.auth.transport.requests.Request()
    return google.oauth2.id_token.fetch_id_token(request, "https://api.anthropic.com")


client = anthropic.Anthropic(
    credentials=WorkloadIdentityCredentials(
        identity_token_provider=fetch_google_identity_token,
        federation_rule_id=os.environ["ANTHROPIC_FEDERATION_RULE_ID"],
        organization_id=os.environ["ANTHROPIC_ORGANIZATION_ID"],
        service_account_id=os.environ["ANTHROPIC_SERVICE_ACCOUNT_ID"],
        workspace_id=os.environ.get("ANTHROPIC_WORKSPACE_ID"),
    ),
)
```

Calls to `client.messages.create(...)` need no changes after this.

**For ports to other languages.** The counterpart of Python's `identity_token_provider` is `identityTokenProvider` in TypeScript and `identityProvider` in PHP. C# names it `IdentityTokenProvider`, Go uses `option.WithFederationTokenProvider()`, Java uses `IdentityTokenConfig`, and Rust uses `.identity_token()`. Setting the option hands the exchange and refresh loop to the SDK, and wherever it takes a provider, the same freshness requirement applies.